A university media technician writes a script to capture lectures from Zoom and asks for 25 frames per second, but the setting has no effect on the video that arrives. His script configures sound first and picture second.

That order is the problem. The RTMS troubleshooting guide in the partner-built Zoom plugin, found in Anthropic's knowledge-work-plugins repository, describes a bug in the Zoom RTMS SDK: video parameters are ignored when they are set after audio parameters, so `setVideoParams` appears not to work. The workaround is to call `setVideoParams` before `setAudioParams`, and to join after both:

```javascript
// CORRECT ORDER
client.setVideoParams({ codec: 7, fps: 25 });
client.setAudioParams({ codec: 4, sampleRate: 3 });
client.join(payload);
```

Here `codec: 7` selects H.264, which the guide requires for frame rates above 5.